**Q: My project subagent has hooks in its frontmatter, but they never fire when I run Claude Code with `-p` on a fresh checkout. What am I missing?**

Most likely the workspace trust dialog. Claude Code runs the frontmatter hooks of a project subagent only after you accept that dialog for the folder the agent file came from. A `-p` session doesn't count as acceptance, so `-p` runs alone leave those hooks inactive. Accept the dialog for that folder first.

Don't carry this rule over to skills. Frontmatter hooks in a project skill follow the trust rule for hooks in settings files instead, so they can run under `-p` even in a folder you haven't trusted.